The Noteplan MCP server, a plugin in the Claude marketplace for the NotePlan app on macOS, includes search. Its listing states that it can "Search across all notes with full-text and property filters." The scope given is every note in NotePlan, and two kinds of filter are named: full-text filters and property filters.